**Q: Anthropic's marketing plugin builds a full buyer persona when it plans a campaign, right?**

No. The plugin's campaign-plan skill, which you run with `/campaign-plan`, tells Claude to write a brief audience profile for campaign planning, and it says explicitly that this is not a full persona. The profile follows a two-sentence template:

> "[Role] at [company type] who is struggling with [pain point] and looking for [desired outcome]. They typically discover solutions through [channels] and care most about [priorities]."

Six blanks get filled in: the role, the type of company, the pain point, the desired outcome, the channels through which these people discover solutions, and their priorities.